**How much faster did HubSpot's troubleshooting get with Claude?**

HubSpot reported that complex technical troubleshooting went from 3-5 days to under an hour. The saving applied when its customer success managers (CSMs) used Claude to troubleshoot customer escalation workflows directly. This is HubSpot's own figure, drawn from its internal analysis of select customer implementations within specific departments through 2025. The case study on HubSpot's use of Claude describes its metrics as illustrative only and notes that results vary by configuration, usage and context.